**`--previous=$p` in the Helm log command**

The `--previous=$p` flag, run once with `false` and once with `true`, makes this loop collect current and previous container logs from a Helm install of a compromised Claude Enterprise MCP tunnel. `umask 077` restricts permissions on the file, and both passes append to `~/tunnel-logs.txt`. An install with another install name uses it in place of `mcp-tunnel`.

```bash
for p in false true; do
  (umask 077; kubectl logs -n mcp-tunnel -l app.kubernetes.io/instance=mcp-tunnel --previous=$p \
    --all-containers --prefix --timestamps --tail=-1 --ignore-errors --request-timeout=20s >> ~/tunnel-logs.txt)
done
```

The file can hold sensitive data. Spend 1 minute at most on this step.